**What gets queued when a session starts or wakes up**

Creating a session in a Claude API self-hosted environment puts a unit of work into a queue. The same happens when new messages arrive for a session that has long been dormant. An environment worker finds this work by polling and then runs it in a self-hosted sandbox. Each such unit is called a work item, and the beta API represents it as a `BetaSelfHostedWork` object.